**My MCP tunnel's page in claude.ai has a Beta badge. Can I use the normal Claude Enterprise steps to fix its wrong tunnel ID?**

That depends on which release you run. A **Beta** badge marks a research preview tunnel. So does a **Beta token** on the page, or the absence of a **Connect tokens** section. For a research preview tunnel, the procedure for correcting a wrong domain or ID applies only on release 3.0.0 or later.

On 3.0.0 or a newer release, go ahead with the procedure. On anything earlier, the steps don't apply, and you have two routes: follow the upgrade from research preview, or contact your Anthropic account team.